Thirty-day data retention is required by certain Claude models, and a customer of your product may want exactly those models. Another customer may care most about deciding who holds its safety data. A third may prefer that whatever safety monitoring finds is read by your staff or theirs and not by Anthropic's team. A company serving Claude that hears any of these requests has a use case for offering Enterprise Frontier Safeguards (EFS) to its customers, a capability currently in beta.